Some Claude API errors sent to code in a `limited` Claude Managed Agents sandbox may end with a suggestion to use a sandbox that has full or unrestricted network access. Following that suggestion is a mistake, and the restricted calls belong outside the sandbox instead. The risk is that anything inside the sandbox could get out once the environment is switched to `unrestricted` networking. Managed Agents is a beta feature that uses the `managed-agents-2026-04-01` header.